**My team wants a Claude Managed Agents session to produce a single pull request and keep improving it until it meets our bar. Do we build that review loop ourselves?**

You don't have to. When a session's job is one checkable deliverable, such as a PR, a report or an artifact, the default way to start it is a `user.define_outcome` event rather than a `user.message` event. You supply a rubric, which is the set of criteria the work must meet. The harness grades each iteration against that rubric, and the agent revises until the work passes.

Choose one event for the kickoff: send `user.define_outcome` or `user.message`, never both. In the Python SDK, either event goes through `client.beta.sessions.events.send`. The optional `max_iterations` field on the outcome event defaults to 3 and can go up to 20.